A message from Anthropic about an interview transcript, or one passing along published findings or insights from research interviews the recipient joined, can follow participation in a study. Both kinds of contact are part of the terms for Anthropic Interviewer, the research survey tool on Anthropic's consumer Claude products, when the session was finished on September 29, 2026 or later.